**Q: We're drafting a big enterprise proposal, and a colleague told me the Brand Voice plugin's example turns every tone dial up to high for that format. True?**

Not quite: two of the three tone settings are high, and one is medium. The enterprise proposal executive summary example in before-after-examples.md, a reference file in Tribe AI's Brand Voice plugin for Claude Cowork, sets formality at HIGH, which it describes as structured, precise language. Technical depth is also HIGH, because the text names specific features (buying signals, tech stack analysis) and includes ROI math. Energy stays at MEDIUM, annotated as "measured confidence, not hype". The example was written for a fictional B2B SaaS company, so your proposal should take its features and numbers from your own brand guidelines and context.